**What's the Attention connector for Claude, and what would I use it for?**

Attention is a connector listed in the Claude marketplace under the tagline "Search, analyze, and act on client conversations." A connector links an outside service to Claude so that you can work with that service's data from inside a Claude conversation. In Attention's case the data is sales conversations: the listing says you can search them, analyze them and take action on them directly from Claude. The marketplace page has an "Add to Claude" button for adding it. Sales teams would use it to work with their client conversations from Claude, asking in natural language.